While moving an old configuration-export script to a new server, a developer at a museum network finds a setup note: create the key with `read:compliance_org_settings`. The key creation form offers no such option.

The note is out of date. In Claude's Compliance API, `read:compliance_org_settings` is a retired scope. It authorizes no request, and it cannot be selected or granted when a key is created. The endpoint the script calls is:

```text
GET /v1/compliance/organizations/{organization_id}/settings
```

That endpoint requires `read:compliance_org_data`, the scope the other organization endpoints also use. Its 403 message lists `read:org_audit`, the read-only audit scope that covers every Compliance API read endpoint, as accepted too. The developer creates a Compliance Access Key (`sk-ant-api01-...`) with `read:compliance_org_data` selected and corrects the setup note.